# Worked example: what `claude plugin marketplace add` builds from each input

A marketplace source tells Claude Code where to fetch a `marketplace.json`. The command `claude plugin marketplace add` derives the source's type from the shape of its argument. Here are eight inputs and their results.

| Argument | Source type | Reason |
| :- | :- | :- |
| `acme/plugins` | `github` | `owner/repo` shorthand |
| `acme/plugins@stable` | `github` | `owner/repo@ref`; `owner/repo#ref` also works |
| `git@git.example.com:team/plugins` | `git` | `user@host:path` form |
| `https://git.example.com/plugins.git#stable` | `git` | Ends in `.git`, and `#ref` pins the ref |
| `https://github.com/acme/plugins` | `git` | Names a github.com repository |
| `https://example.com/marketplace.json` | `url` | Matches no git form |
| `./market/.claude-plugin/marketplace.json` | `file` | Path to a `.json` file |
| `./market` | `directory` | Path to a directory |

The fifth row deserves attention: a full github.com URL gives a `git` source, while only the shorthand gives `github`. A gitlab.com repository URL, or an `http://` or `https://` URL containing `/_git/`, is also treated as `git`. Any remaining `http://` or `https://` URL becomes `url`. The `file` and `directory` types each store their location in a `path` field.

Five types can never come out of this command: `npm`, `settings`, `skills-dir`, `hostPattern`, and `pathPattern`.

The five types that the command does produce (`url`, `github`, `git`, `file`, and `directory`) also load when you write them by hand in the `extraKnownMarketplaces` setting, and so does `settings`. Writing `skills-dir`, `hostPattern`, or `pathPattern` there fails with `Unsupported marketplace source type`.